An insurance-claims summarization platform serves dozens of carriers. Its logs record timestamps and latency, and an operations engineer realizes that nothing stored would connect a particular Claude response to the carrier it was produced for.

Platforms serving Enterprise Frontier Safeguards (EFS) customers should close this gap with one log entry per response. For each response that has a message ID of the form `msg_...`, the platform logs that ID together with the customer's user profile ID, the same value it sent in the `anthropic-user-profile-id` request header.

With the two IDs stored side by side, the engineer has a lookup from message to carrier. That log can help the platform trace Safety Cases and Access Transparency records to a specific customer.